**What a bootstrap server could newly deliver in Claude Desktop v1.25927.0**

Remote configuration from a bootstrap server covered more settings after the Claude Desktop release of 2026-08-04, v1.25927.0, with one condition: any key naming a local executable went through the consent prompt of `trustBootstrapLocalExec`. For Bedrock, the additions were `inferenceBedrockProfile`, `inferenceBedrockAwsDir`, and `inferenceBedrockAwsCliPath`. Foundry gained `inferenceFoundryTenantId` and `inferenceFoundryClientId`, and Vertex gained `inferenceVertexCredentialsFile`. The rest were `disableDeepLinkRegistration`, `microsoftAuthBroker`, `userContentRendererUrl`, and `inferenceCredentialHelper` together with its TTL, timeout, and silent-refresh keys.